A take-over is a way to deny a tool call from the loop of the Claude SDK tool runner (beta), and it works in some SDKs only. Inspect the tool call in the yielded message, then send the assistant message and a `tool_result` for every call yourself. Limit the number of turns. In TypeScript, with `toolResults` holding one `tool_result` per call:

```typescript
runner.pushMessages({ role: "assistant", content: message.content }, { role: "user", content: toolResults })
```